**Our audit pipeline drops Compliance API agent updates that look empty. I have a `ccr_agent_updated` entry whose `updated_fields` is just `["is_virtual"]`. That's a no-op, right?**

No, keep it. In the feed at `GET /v1/compliance/activities`, a `ccr_agent_updated` entry with `["is_virtual"]` as its only updated field means an auto-provisioned Claude Code agent was promoted to a configured agent. Two things can cause the promotion: an update request aimed at that agent, or binding an agent proxy profile to it. When "is_virtual" shows up in `updated_fields`, the update was the first administrator action on an auto-provisioned agent. That change of state is durable, and it counts even if the request supplied no other field.